An indie game developer set up a reminder in Claude Code about leftover debug statements. This week she is chasing a physics bug and adding log lines on purpose, so the reminder has become noise. She wants it quiet for a few days without losing it.

With hookify, Anthropic's plugin for creating hooks from markdown files, each rule lives in its own `.local.md` file, and the frontmatter has an `enabled` setting. To disable a rule temporarily, she edits that file and sets `enabled: false`:

```markdown
---
name: warn-debug-code
enabled: false
event: file
pattern: console\.log\(|debugger;|print\(
action: warn
---
```

Once the bug is fixed, setting `enabled: true` brings the rule back. If she would rather not open the file, hookify offers an interactive tool that enables and disables existing rules:

```
/hookify:configure
```